The policy-monitor skill, part of the privacy-legal plugin in Anthropic's anthropics/claude-for-legal repository, names the kinds of request it is meant to handle. Its description lists four sample phrasings: "does our policy cover this", "we want to start doing X — does the policy need updating", "run the policy monitor" and "policy sweep". It also applies more broadly whenever a user wants to locate the places where the privacy policy has stopped matching what the team actually does.